Three GitHub CLI commands make up the entire tool list for reviewing links on pull requests in the Claude Cookbooks: one for viewing a pull request, one for showing its diff, and one for commenting on it. They are written as these patterns:

```
Bash(gh pr comment:*)
Bash(gh pr diff:*)
Bash(gh pr view:*)
```

The patterns are the value of the `allowed-tools` frontmatter field in `.claude/commands/link-review.md`, the link-review command of the anthropics/claude-cookbooks repository, where they appear on a single line separated by commas.